Suppose a driver writes to an insurer's Claude support chatbot about a newly bought electric car. Did Claude grasp what the driver wanted, which steps had to come next, and what outcome would settle the matter? Asking those questions over a sampled batch of conversations produces a percentage, and Anthropic suggests aiming for at least 95. The metric that this review yields is called query comprehension accuracy, and it reflects Claude's interpretation of customer inquiries.